**`key` and the names in `tags`**

`key` is the name of a project tag key, and the Claude Admin API (project tags beta) compares it character for character with each name that code sends in `tags`. Letter case matters in that comparison. Values get the same treatment, so a change of case produces a different value. The comparison also separates Unicode forms: one piece of text encoded in two forms counts as two values.